**We're two people shipping an agent on the Claude API, and we never built any quality tests. My cofounder wants to swap to a different model to save money. Good first move?**

It's the move to save for the end. With no eval (no way to measure output quality), work through the cost levers in this sequence:

1. Caching
2. Input trim
3. Agent-loop hygiene
4. Output
5. Batch
6. Effort
7. Model

The model sits at the bottom because a swap is the riskiest change when nothing can tell you whether quality dropped. This order is specific to apps without an eval. Once you have one, the sequence changes, and exploring model and effort combinations comes early because you can measure the result.